**`BetaContainerSkill`**

`BetaContainerSkill` is the beta Messages type in the Claude SDKs for the container Skill reference. It was previously called `BetaSkill`. The new name took effect on August 27, 2026, in Python SDK 1.2.0, TypeScript SDK 0.122.0, Go SDK 1.68.0, Java SDK 2.59.0, Ruby SDK 1.67.0, and C# SDK 12.44.0.